`auto_raise` is a read-only field on a spend limit object in the Claude API (beta). It describes the automatic raise on that limit and is `null` when there is none. Only the per-user limit of a Claude Enterprise member can have one. The raise is set when the member's spend limit increase request is approved automatically. Anthropic reverts the limit some time after the raise's `expires_at`, so the revert is not promised at that exact timestamp.